Marcus, an IT automation engineer at a publisher on the Enterprise plan, already runs a script that clears out old Claude chats and projects through the Compliance API. He now wants it to remove the records of a few Slack threads where Claude worked, and he wonders whether to ask for a second credential.

He probably doesn't need one. Deleting a Claude Tag session (the stored record of Claude's work in Slack) takes a Compliance Access Key with the `delete:compliance_user_data` scope. That same scope lets a key delete chats, files, projects, and code artifacts, so a key that already has it can delete Claude Tag sessions too. If his key lacks the scope, a primary owner or organization owner selects it when creating a key. The session delete endpoint is in beta and requires the Enterprise plan with the Compliance API enabled.